Take an eval of 50 cases in which 5 time out before the Claude-powered app returns anything scorable. Until the harness is repaired, the score is computed over the 45 cases that ran. If the harness had logged such breakdowns as zeros, a decision on how to treat them would have to come first, ahead of any comparison between variants. The lasting solution is a working harness, since content edits do not touch these cases. This is how `/claude-api hillclimb` handles its harness/infra bucket.